**Q: Planning a timeline. Between registering our Claude sign-in app and opening it to the public, is there a gate we don't control?**

Yes, a review by Anthropic. With signing in with Claude (beta), a newly registered app begins in testing, and during that stage the only people who can sign in are the app's test users. Opening it to other Claude users takes two actions: you publish the app, and Anthropic reviews it. Use the testing stage to exercise the flow with your test users, and place the publish-and-review step ahead of your public launch.